Race results for a running club's timing system are stored under bare numbers with no extension. When the Ruby backend uploads one to the Claude API, the developer wants to state what the file is called and what kind of content it holds, without renaming anything on disk.

`Anthropic::FilePart` in the Anthropic Ruby SDK does this. It wraps the contents and takes `filename:` and `content_type:` arguments, giving control over the upload's file name, its content type, or both. The wrapped object is then passed as `file:`.

```ruby
anthropic = Anthropic::Client.new
file = Anthropic::FilePart.new(File.read("/path/to/file"), filename: "/path/to/file", content_type: "...")
file_metadata = anthropic.files.upload(file: file)
puts(file_metadata.id)
```

The developer fills `filename:` with a readable name for the race and replaces `"..."` with the file's content type. Where the name on disk is already right, passing a `Pathname` sends it.